An email-drafting tool fails with a Claude API error reading "Invalid `signature` in `thinking` block" and nothing more. Its developer recalls a similar error, sets `prefix_mismatch_behavior` to `"drop_block"`, and expects the problem to vanish.

That setting, sent with the beta header `thinking-binding-controls-2026-08-01`, addresses the prefix check failure, whose message says "The block is bound to a different conversation." His message lacks those words, so the setting might not clear it. These lookalike errors are separate problems:

* A message that stops after "Invalid `signature` in `thinking` block", or says "cannot be modified", falls under thinking troubleshooting.
* A message about `budget_tokens` falls under extended thinking troubleshooting.
* A message about `temperature` or a prefilled reply concerns other request fields.

His truncated signature message belongs to the first group, so thinking troubleshooting is where he should look.